**Q: My old MCP connector requests never set `tool_configuration`, so Claude got every tool on the server. I assume there's nothing for me to change in the body when I migrate?**

There is one addition. Under the deprecated `mcp-client-2025-04-04` beta header, leaving out `tool_configuration` meant all tools were enabled. With `mcp-client-2025-11-20`, the equivalent in the Claude Messages API is an MCPToolset, an entry of type `mcp_toolset` in the `tools` array, that has neither `default_config` nor `configs`:

```json
"tools": [
  {"type": "mcp_toolset", "mcp_server_name": "example-mcp"}
]
```

Set `mcp_server_name` to the `name` in your `mcp_servers` entry, here `example-mcp`. You can skip both configuration fields for the all-tools case, but the toolset itself accompanies the server definition. The MCP connector is in beta.